**Keeping retries from outliving a time limit**

A Claude API call bound by a time limit should fail instead of waiting for another attempt that it has no time to make. In the Python code of the Claude Cookbook's latency notebook, three situations end such a call with `TimeoutError`: the request timed out, the limit has already gone by, or too little time is left for the 10-second pause between tries. Timeouts are recognized as `anthropic.APITimeoutError` or `httpx2.TimeoutException`. All three rules apply only when the notebook's `timed_stream()` function received a `deadline`, which is a `time.perf_counter()` value.

```python
# e is the caught exception
if deadline is not None:
    timed_out = isinstance(e, (anthropic.APITimeoutError, httpx2.TimeoutException))
    if timed_out or time.perf_counter() >= deadline:
        raise TimeoutError from None

# later, just before time.sleep(10)
if deadline is not None and time.perf_counter() + 10 >= deadline:
    raise TimeoutError from None  # no time left to wait and try again
```